**Write scopes of the remote Microsoft 365 connector**

`Mail.Send`, `Mail.ReadWrite`, `MailboxSettings.ReadWrite`, `Calendars.ReadWrite`, `Files.ReadWrite.All`, `ChatMessage.Send`, `ChannelMessage.Send` and `Chat.Create` are the write scopes of the remote Microsoft 365 connector, which Anthropic hosts for Claude Desktop on 3P. They are Microsoft Graph permissions that make write actions available once approved on the connector app. Not every tenant that uses the connector has approved them. A tenant that consented before Anthropic added the write scopes remains read-only until those scopes are approved.